**Before you lower the expiry number: four questions for EFS storage on Amazon S3**

Enterprise Frontier Safeguards (EFS), which is in beta, can keep a workspace's data in an Amazon S3 bucket in your own AWS account, a feature called customer-owned storage. Its setup file has a single value that you can set yourself: `ReviewExpiryDays` in CloudFormation, or `review_expiry_days` in Terraform. It counts the days until Safety Case files and your team's responses expire. The default is 2,555, roughly 7 years, and the maximum is 9,999. Suppose someone proposes 90.

*Will unfinished reviews be spared?* No. A file expires on schedule whether or not its review is complete. For that reason, ask your Anthropic account team before you set a low number.

*Does 90 apply only to new files?* No. Files already in the bucket follow the new number too, so a reduction can expire older files and remove earlier versions.

*Is a file gone on day 90?* It expires then, but it stays as an earlier version for the same number of days again, another 90 here. Replaced and deleted files also stay as earlier versions for that period. If a file has to be removed at once, delete every version of it.

*Do summaries follow the same clock?* Only partly. A summary expires after 28 days when that comes sooner than the configured number, as it does with 90. Its earlier version then lasts at most 3 days.